# Marketplace keys, mods, and policy errors in Claude Code

Organizations govern Claude Code plugins through managed settings, a policy that reaches each machine from the claude.ai admin console, through an MDM policy, or as a `managed-settings.json` file. Plugins come from marketplaces, which are catalogs Claude Code fetches from a git repository, a URL, or a local path.

Three settings keys refer to marketplaces by where they come from. `extraKnownMarketplaces`, `strictKnownMarketplaces`, and `blockedMarketplaces` all accept marketplace `source` values. A source for a GitHub-hosted marketplace looks like this:

```json
{ "source": "github", "repo": "your-org/stable-tools" }
```

Users meet this policy layer when it stops them. Someone working with a marketplace may see it reported as `blocked by enterprise policy`. The wording points at the organization's own configuration: a policy setting sits behind the message, and an administrator resolves the report by finding that setting.

Mods are a particular kind of plugin. A mod runs JavaScript inside Claude Code itself, and an organization has the option to turn mods off or to limit them.

Mistakes in a policy file don't always have the same reach. Provided `managed-settings.json` parses as JSON, one invalid entry leaves the remaining policy standing, and the other entries continue to apply. An administrator who sees most of the plugin policy working while one piece has no effect should therefore consider whether that one entry is invalid.